Agent Skills (folders of instructions, scripts, and resources that extend Claude) depend on the code execution tool. That tool is their link to the Messages API, and the code execution environment is where they run. Two requirements follow for every request that uses a Skill. The `tools` array has to contain the code execution tool, and the chosen model has to be one that the tool's API support section lists. In Python, the tool entry looks like this:

```python
tools=[{"type": "code_execution_20250825", "name": "code_execution"}],
```